**New here: what is a workspace actually for?**

*We just set up a Claude Console organization for the Claude API, with three teams sharing it. Do we need workspaces, and how do people normally split them?*

A workspace is a partition inside one Claude Console organization. It separates four things: API keys, spend limits, rate limits, and usage reporting. With three teams, that lets each team's keys, limits, and usage figures sit apart while everyone stays in the same organization.

The usual layout is one workspace per team or one per environment, such as sandbox and production. If you'd rather script the setup than click through the Console, the Admin API can create workspaces; the Python SDK exposes it as `client.beta.organization.workspaces`. The Admin API isn't available for individual accounts.